A technical writer keeps release notes in a Zoom document but edits everything else as Markdown in his own editor. He wants the document's text pulled out in that same format so he can fold it into the changelog.

`get_file_content`, a tool on the Zoom Docs MCP server in the Zoom plugin (anthropics/knowledge-work-plugins), retrieves a Zoom Docs document in Markdown format. The plugin's tool reference gives its verified scope as `docs:read:export`. It takes one required parameter, the string `fileId`, which is the document's unique identifier:

```json
{ "fileId": "<document identifier>" }
```

The spelling differs from the companion tool: `create_file_with_content` returns a field called `file_id`, while `get_file_content` names its parameter `fileId`.